**Commented diff: turning a Claude request in C# into a beta tool request**

This patch changes a working `Program.cs` that uses the Anthropic C# SDK so that it can call a tool feature behind an `anthropic-beta` header. Removed lines start with `-` and added lines with `+`.

```diff
 using System;
 using Anthropic;
-using Anthropic.Models.Messages;
+using Anthropic.Models.Beta.Messages;

 AnthropicClient client = new();

-var response = await client.Messages.Create(new MessageCreateParams
+var response = await client.Beta.Messages.Create(new MessageCreateParams
 {
     Model = "claude-opus-5-6",
     MaxTokens = 4096,
+    Betas = ["<beta-flag>"],
-    Messages = [ new UserMessageParam { Content = "..." } ],
+    Messages = [ new BetaUserMessageParam { Content = "..." } ],
+    Tools = new BetaToolUnion[] { new BetaSomeTool { ... } },
 });

 Console.WriteLine(response);
```

The first two changes go together. A feature that requires the beta header uses the `Anthropic.Models.Beta.Messages` namespace and the `client.Beta.Messages.Create` path. A feature without that header stays on `Anthropic.Models.Messages` and `client.Messages.Create`, and needs none of this patch.

Inside the request object, `Model`, `MaxTokens` and `Messages` keep their places. `Betas` is new and carries the feature's flag, which replaces the `<beta-flag>` placeholder. The user turn changes class from `UserMessageParam` to `BetaUserMessageParam`.

The `Tools` line is there because this is a tool feature. On the beta path, tool definitions are wrapped in an array of `BetaToolUnion`. Replace `BetaSomeTool` and its `...` with the real beta tool class and its settings before building.

Two parts survive the patch untouched. The `Create` call is awaited on both paths, and because the file consists of top-level statements (code written directly at file level), `await` appears right there in the file body. The final line also stays, since `Console.WriteLine` can print the whole returned object.